A store manager is staring at racks of unsold winter coats in spring. He asks, "what should we discount to clear last season's inventory?" and wants an answer drawn from his own numbers.

That is the job of the merchant agent in Anthropic's commerce blueprint, which supports the people running a store and answers from their own data. It can do four things. It answers questions about sales performance, like what's selling and what isn't. It tracks inventory and proactively flags problems, such as an item about to sell out before a promotion starts. It recommends pricing and promotions based on the store's own sales history. It also drafts marketing campaigns to move the products that need moving.

For the coats, he could get a discount recommendation and then a draft campaign.